Red, green and blue separate the findings in a Claude Code usage report by what they mean. Red signals waste or an anomaly, green a healthy signal, and blue a neutral fact. Claude picks the color by choosing a class for each finding's div. In Anthropic's session-report skill, the red class is `.take bad`, the green one is `.take good`, and the blue one is `.take info`.